Imagine Claude summarizing a batch of sublease agreements. If every summary shares one structure and approach, the batch meets the success criterion named consistency. If each summary also reduces its agreement to the essential points while retaining the important details, it satisfies conciseness. Both are suggested measures for assessing how well Claude performs legal summarization.